**Workers and URL-referenced content**

Workers are the processes that you deploy to poll an environment on a self-hosted Claude Managed Agents server, and they report back with tool results. They can't hand back an image or a document by URL. If a worker's tool result has a `url` source, the server responds with a `400` error. Check for this in worker code before you move an application over from the hosted service.